**Finding the calls a Managed Agents session is waiting on**

To learn which tool calls are holding up a Claude Managed Agents session that has run out of other work, read the list of outstanding calls it reports. Some entries may need your approval, and others may be custom tool calls that lack a custom tool result from your application. The IDs are in `stop_reason.event_ids`. In the beta API, that array belongs to a `session.status_idle` event, and `stop_reason.type` on the event is set to `requires_action`.